**Q: Say I've confirmed a household's accounts in Claude for Financial Advisors, and then another account shows the same surname, or one of mine has an odd title. Is Claude allowed to adjust the list?**

No. For account-only systems such as custodians, which record accounts and owners but have no household object, the plugin's rules tell Claude to take your confirmed set as given. They spell out four prohibitions:

- Never add an account because its owner's name matches.
- Never drop an account because its title looks different.
- Never widen a single account the advisor named to its household.
- Never narrow a household to one account.

The account with the matching name stays out unless you confirm it, and the oddly titled account stays in because you already did.